**Q: Building an "edit an earlier message" feature on Claude message threads. Which argument do I give `fork()` to branch from an older response?**

There isn't one to give. In the SDK helper for message threads (beta, header `message-threads-2026-08-12`), a fork begins from the entire conversation every time and can't begin from an earlier response. For your feature, read `thread.params`, which holds the helper's fields plus the full conversation. Trim `messages` to the point you want to resume from, and pass the result to the method that creates a helper. That starts a new thread without the later turns. Supply your request options again unless you use Ruby, since the other SDKs' params omit them, and keep the `cache_control` breakpoints at 4 or fewer.